**`TaskCreated` decision control**

`TaskCreated` is a Claude Code hook event whose handler can signal with an exit code or with a top-level `decision` in its JSON output. Exit code 2 or `decision: "block"` cancels the task and returns the message to Claude. The universal field `continue: false`, which normally ends Claude's turn after a hook runs, is ignored for this event.